**Minor severity in the ib-check-deck skill**

Minor is the lowest of the three severity levels defined by the ib-check-deck skill, which belongs to the Pitch Agent plugin in Anthropic's anthropics/financial-services repository. Issues at this level are described as "polish items". The classification names four of them for a presentation: font or color inconsistencies, date format variations, spacing or alignment issues, and orphaned text.